A startup's head of finance asks for an export of unknown counterparty wallets shortly before a meeting. He would like to know the size of the labeling job without opening the spreadsheet.

The `tres-export-3rd-party-contacts` skill in the TRES Finance plugin for Claude Code tells Claude to present the finished workbook with a brief summary of three things:

- how many unique unidentified addresses were found,
- the total number of transactions involving those addresses,
- a link to the XLSX file.

An unidentified address is an external counterparty address that has not been named yet in TRES. After the summary, Claude explains what each of the two tabs is for. "Contacts" is the import-ready sheet where names and optional tags are entered, and "Address details" is the reference tab with detected networks and activity statistics.